A ticket-booking company wants three separate looks at every change to its seat-reservation code. The developer has started defining Reviewer A, Reviewer B and Reviewer C with identical settings.

One definition is enough in Claude Managed Agents (beta). An agent on a coordinator's roster, its list of delegates, can be spawned many times within a multiagent session. Each spawn runs in its own thread with a separate conversation history, so the lead can send the same brief to several read-only reviewers and get independent passes.

The developer creates one reviewer and lists its ID once in the lead's `multiagent` block, shown in Python:

```python
"subagents": {"type": "enabled",
              "predefined_agents": [reviewer.id, {"type": "self"}]}
```

The reviewer's `description` can mention this use: "Spawn several on the same change for independent reviews." The threads run in parallel in the same container and share the filesystem.